**Q: Vim mode user. Space won't start dictation in Claude Code unless I'm in INSERT, and in the transcript viewer it just scrolls. Fix?**

`Space`, whether held or tapped, triggers Claude Code voice dictation only in places where that keypress would otherwise type into the prompt. Outside INSERT, vim mode treats `Space` as a command, and the transcript viewer uses it to page through the conversation.

Rebind the dictation key to a modifier combination such as `meta+k`. With that binding you can dictate in vim mode outside INSERT. You can also dictate from the transcript viewer, where the option applies to hold mode, the push-to-talk mode that records while the key is held.